Starting from an email address, a Python script can sign a Claude Enterprise member out everywhere in two Admin API calls, given a key with both `read:members` and `write:members`. The member list supplies the `id`, and the beta sign-out consumes it:

```python
import anthropic

client = anthropic.Anthropic()

for member in client.organization.users.list(email="jane@example.com"):
    user = client.beta.organization.users.sign_out(member.id)
    print(user.id, user.role)
```

The printed role is the one the member already had, because the 200 response from `client.beta.organization.users.sign_out` is the unchanged `user` object.